**Sandbox attributes on Claude Code's safety_event**

*Q: My query filters old `claude_code.safety_event` records with a numeric comparison on `sandbox_violation_count`. Isn't that field an integer?*

It's a string, ranging from `"0"` to `"20"`. On Claude Code v2.1.307 through v2.1.311, it counts the distinct connections or requests from the call's command that the sandbox's network proxy refused. Refusals are tallied for a sandboxed command that finished in the foreground. To find proxy refusals, filter for a value that is present and not `"0"`.

The companion attribute `sandbox_enabled` is also a string: `"true"` when sandboxing is on for the session, otherwise `"false"`. Claude Code v2.1.312 and later don't send this OpenTelemetry event.